**Does Claude Code work in PyCharm, or is it only a terminal tool?**

It works in PyCharm. Claude Code integrates with JetBrains IDEs through a dedicated plugin, and that plugin supports most of the JetBrains family. The supported IDEs include:

- IntelliJ IDEA
- PyCharm
- Android Studio
- WebStorm
- PhpStorm
- GoLand

The plugin adds editor features to Claude Code. Two of the main ones are interactive diff viewing, which opens Claude Code's proposed code changes in the IDE's own diff viewer, and selection context sharing, which passes your current selection or tab to Claude Code automatically. The six names above are not the full list, but support covers most JetBrains IDEs rather than every one.